# Briefing: the handoff from Task 2 to Task 3 in initiating-coverage

**Subject.** The initiating-coverage skill, in the equity-research plugin of Anthropic's financial-services GitHub repository, defines a verification step between Task 2 (Financial Modeling) and Task 3 (Valuation Analysis).

**What crosses the handoff.** Task 2 delivers an Excel model. Its six essential tabs are Revenue Model, Income Statement, Cash Flow Statement, Balance Sheet, Scenarios and DCF Inputs. The last of these is prepared for the Task 3 valuation, and DCF stands for discounted cash flow.

**What the checklist asks.** The skill lists six items to confirm before proceeding:

```
- [ ] Historical financials extracted (if needed) or provided
- [ ] Excel file created and can be opened
- [ ] Model has all 6 essential tabs (Revenue Model, Income Statement, Cash Flow, Balance Sheet, Scenarios, DCF Inputs)
- [ ] Historical data (3-5 years) incorporated
- [ ] Projections complete (5 years forward)
- [ ] Scenarios complete (Bull/Base/Bear)
```

**What three of the tabs must contain.** On the Cash Flow Statement tab, the skill expects operating, investing and financing activities. On the Balance Sheet tab, it expects assets, liabilities and equity. Both tabs carry historical as well as projected figures, and both must include all line items. The Scenarios tab is a table comparing the Bull, Base and Bear cases. All three cases must be completed, and each must have its own parameters.